A developer maintaining a logistics dashboard in Java wants to add several Claude capabilities at once, and she can't tell which client path each one belongs to. Her imports keep clashing because two classes are both called `MessageCreateParams`.

The Claude API Java SDK splits features between two endpoints. Context editing, the MCP connector and task budgets are beta and go through `client.beta().messages()`, with types from `com.anthropic.models.beta.messages`. User profiles, Agent Skills, cache diagnostics, generated files, the memory tool, programmatic tool calling, strict tool use, tool search and web search are non-beta, so their message requests go through `client.messages()`, with types from `com.anthropic.models.messages`.

Each package defines its own `MessageCreateParams`. For the dashboard's web search request she imports `com.anthropic.models.messages.MessageCreateParams`; for a request with a task budget she imports `com.anthropic.models.beta.messages.MessageCreateParams`.